Re-baselining a Claude-powered app on the next model without rebuilding its eval is half the value of a hill-climb; the change going into the pull request is the other half. That is why committing the eval is the recommended answer when a run ends with the eval and flow directory uncommitted. The alternatives are committing transcripts along with it or committing nothing, the same set as after eval-building. `/claude-api hillclimb` presents this choice with fresh file and size counts that reflect its multiple rounds.